Someone who left an insurance company months ago still has a working login to the accounting system. The identity team lead who spotted it wants a complete list of what auditors look at regarding who can get in.

That list appears under access controls, one group of IT general controls (ITGCs) in the audit-support skill of Anthropic's finance plugin. The lingering login falls under de-provisioning, which means terminated users are removed timely.

Five more controls complete the group. User access provisioning means new access requests require approval. Privileged access management means admin and superuser access is restricted and monitored. Periodic access reviews recertify user access on a defined schedule. Password policies cover complexity, rotation and lockout. Segregation of duties enforcement prevents conflicting access. ITGCs support the reliable functioning of application controls and automated processes, so the lead checks all six rather than the one failure alone.